A contractor inherits a TypeScript project pinned to an older Claude Agent SDK release. After she adds one new tool to its in-process MCP (Model Context Protocol) server, built with `createSdkMcpServer()`, every tool on that server vanishes from Claude's view, and nothing is logged about a schema.

This matches how the SDK behaved before TypeScript Agent SDK v0.3.286. A single tool input schema that couldn't be converted to JSON Schema made the server's whole tool listing fail, without a warning, so none of that server's tools reached Claude.

From v0.3.286, only the tool with the unconvertible schema is left out, and the SDK emits a warning naming it. Under Node.js, that is a process warning with code `CLAUDE_SDK_MCP_TOOL_SCHEMA_UNCONVERTIBLE`. She inspects the new tool's input schema, and moving to v0.3.286 or later would make such a problem visible next time.